Ten million Claude Code sessions to date, running at 400K+ per week, and 40M total agent conversations were among the growth figures reported on claude.com on August 26, 2026 for one development environment. The other figures were $73M raised, 800K monthly developers, and use by 56% of the Fortune 500. All of these numbers describe Warp, the AI-powered terminal, and the 40M count refers to Warp Agent conversations.